Someone on a climbing-gym membership app's team has pasted Anthropic's Claude Sonnet 5.5 cost-study score into a table of public SWE-bench Pro leaderboard entries. The developer choosing the team's coding model should take it back out. Anthropic's cost and score figures use a subset of 482 problems, selected for compatibility with its evaluation harness, and they are not comparable to the leaderboard.

The Claude Opus 5.5 and Claude Sonnet 5.5 runs narrow the set to 478. Their grading containers reach only internal package mirrors, so one problem needing a live website was dropped and three more were excluded because the reference solution fails there. The Claude Opus 5.5 system card's SWE-bench Pro results don't belong alongside either, since they came from `max` effort on a different problem set.

The figures suit comparisons among Claude models and effort settings on the same problem count, confirmed afterward on the team's own tasks.